A wedding photographer wants to follow up first with the couples she hasn't spoken to in the longest time. That depends on finding, for each record, the date of the most recent contact.

The CRM field mapping in Anthropic's Small Business plugin (`crm-of-record.md`) calls this "last touch" and names a field for each CRM. In HubSpot it is `notes_last_contacted`. In Salesforce it is `LastActivityDate`, which is set by completed Tasks and Events and is null on a record nothing was ever logged against. In Zoho CRM it is `Last_Activity_Time`, which is populated on Deals but frequently null on Leads.

Those caveats decide what the photographer can get. On Salesforce, a couple with no logged activity shows no date at all. On Zoho CRM, her deals may have dates while her leads often won't.